Priya maintains a small Python service that calls Claude through the raw Messages API. Most of her file is plumbing: a loop that keeps going while Claude wants tools, code that tries failed requests again, and bookkeeping for ongoing conversations. The core of it starts like this:

```python
while stop_reason == "tool_use":
    ...
```

Anthropic's Agent SDK for Python removes that loop. It supplies the agentic loop itself, meaning the cycle that continues while the model keeps calling tools, so Priya subscribes to a message stream instead of writing the `while` statement. Session management, retry and streaming also come out of the box.

Her current approach is not wrong: everything in Anthropic's Agent SDK workshop can be built with the raw Messages API. The difference is the amount of code. The workshop's rough estimate is about 50% fewer lines for equivalent behavior.